**Walk me through what a Claude Code cloud session does after I submit a task. Is it different if we host it ourselves?**

An Anthropic-hosted session goes through four stages:

1. Your repository is cloned to a VM that Anthropic manages, and your setup script runs if you configured one.
2. Internet access is set according to the access level of your cloud environment, the saved configuration for network access and session startup.
3. Claude analyzes the code, edits it, runs tests, and checks its work.
4. At a stopping point, Claude pushes its branch to GitHub.

Self-hosting does change this. In a self-hosted environment, your organization's own runners handle the clone and every later step, and the operator configures network boundaries, setup, and push behavior.